**How do I prove that an eval actually exercises the instruction file my Claude API agent loads?**

Run an ablation test in both directions. First disable the instruction file, run the eval, and confirm that the score falls. Then enable it again and read the transcripts to confirm that it engages during the runs. Both halves are needed: one shows that the score depends on the file, and the other shows that the file is really in play. The same test applies to any mechanism the score is supposed to depend on, such as a tool or a memory store. Do it before the first full pass, and repeat it before round 1 of iterative tuning (a hillclimb).